**Q: I stream Claude's replies into a chat window with thinking turned on, and I throw the thinking text away. Is there a way to get the actual answer on screen earlier?**

Set the thinking `display` value to `"omitted"`. The `display` setting in the Claude API decides how much of Claude's reasoning comes back to you. With `"omitted"`, the API doesn't send any thinking text in front of a streamed answer, so the answer can start arriving sooner. Since your chat window discards that text anyway, your users lose nothing they were seeing. Two limits are worth knowing. The speed benefit applies to streaming, and the price stays the same, because you are billed for the full thinking under every `display` value.